Which request does each setting go in when you build a code-review agent over raw HTTP? For Claude Managed Agents under the `managed-agents-2026-04-01` beta, sort the settings by what they describe. The reviewer's name, model, system prompt and tools (`name`, `model`, `system`, `tools`) describe the agent. The agent reference, environment, async tool setting, label and mounted repo (`agent`, `environment_id`, `async_tools`, `title`, `resources`) describe one run. The first group is sent to `POST /v1/agents`, and the second follows in `POST /v1/sessions`.